**Q: Am I right that the TypeScript port of toml 0.10.2 in code-migration-kit-with-claude-code wasn't allowed any runtime packages, or even `any`?**

Yes on both counts. The run1-toml Translation Rulebook in anthropics/code-migration-kit-with-claude-code requires zero runtime dependencies, matching the Python toml package, so only the Node standard library is available. It also bans `any`: agents use `unknown` plus narrowing instead. An exception is possible, but each one needs a `TODO(port):` justification on the same line. For the build target, the rulebook specifies ES2022 modules and a strict tsconfig committed at the repo root.